An `Interrupt` hook with the matcher `user` logs interrupts whose `source` is `user` in Claude Code v2.1.335 or later. This entry goes in `.claude/settings.json` and relies on jq to pull out two fields:

```json
{
  "hooks": {
    "Interrupt": [
      {
        "matcher": "user",
        "hooks": [
          { "type": "command", "command": "jq -c '{source, reason}' >> ~/claude-interrupts.log" }
        ]
      }
    ]
  }
}
```

Test it by pressing `Esc` during a response from Claude. The command then adds the line `{"source":"user","reason":"stop"}` to `~/claude-interrupts.log`.